Inline agents and predefined agents are the two kinds of agent in a Claude Managed Agents workflow run (beta), the execution of an agent-written program. An inline agent is defined by the workflow program itself. A predefined agent is one that you list in the `predefined_agents` list of `workflows`. Java and PHP spell the list `predefinedAgents`, while C# and Go use `PredefinedAgents` in `Workflows`.